**From a terminal experiment to application code**

A developer building a sheet-music library tested score uploads against a self-hosted Claude Managed Agents server with cURL. Porting the test to Python, she looks for a place to configure the file beta once, where the client is created.

The Files API is in preview on self-hosted servers and needs the `self-hosted-files-2026-12-09` beta, and each client sends it differently. With cURL, the value goes in a header:

```
anthropic-beta: self-hosted-files-2026-12-09
```

With the SDK, the beta is passed on every call instead of being set once on the client:

```python
client = Anthropic()
betas = ["managed-agents-2026-04-01", "self-hosted-files-2026-12-09"]
files = client.beta.files.list(scope_id=session_id, betas=betas)
```

SDK session calls add the Managed Agents beta automatically. The file beta should go only to the self-hosted server, since the hosted service refuses it.